Purchased material sometimes turns out to be what the top-ranked candidate cause of a nonconformance points at. In that case the work has a route onward to Chain 5 of the Claude for Manufacturing plugin, `supplier-escape-to-alternate-source`. The trigger for that route is the supplier-caused flag, which the `inspection-to-capa` skill (Chain 2) raises under this condition.